Priya runs the monitoring dashboards for a mid-sized logistics firm. One morning her usage charts look thin. The developers who work in the desktop app seem to have vanished from the graphs, although she knows they are coding all day.

The cause is a label change in Claude Code 2.1.332. Claude Code reports telemetry through OpenTelemetry, where the `service.name` attribute identifies the reporting service. That release changed the default `service.name` of desktop Code tab sessions to `claude-code-desktop`, and Priya's filters are keyed on `claude-code`.

Anthropic's changelog gives two fixes. She can update the filters so that they account for `claude-code-desktop`. Alternatively, she can set the `OTEL_SERVICE_NAME` variable to keep the old name:

```
OTEL_SERVICE_NAME=claude-code
```

The first route uses the new default label. The second leaves her existing filters as they are.